Shared resources fail for everyone who shares them. If a business serving customers with Claude holds the key or bucket and it fails, each customer whose traffic depends on it is hit. Moving a customer onto a bucket and key that they hold changes the picture, since trouble there usually, though not always, stays with that single customer. Enterprise Frontier Safeguards (EFS) offers this narrower reach through the customer's own bucket and key.